The admin panel of a car-dealership listing writer shows "Disconnected" in red for a dealer whose manager went through the approval page a second time. The app sets that flag on any failed token step, and support is about to apologize for breaking the link.

Nothing broke. The dealer's Linked billing connection (beta, Claude Platform) was made with the scopes `billing:attribution offline_access`, and the manager approved exactly those scopes again. In that case the code exchange returns `invalid_grant`, and the connection stays as it was. The app should leave the dealer marked as linked.

What the repeat approval doesn't deliver is new OAuth tokens. If the app needs them for this connection, it unlinks the customer and has them link again. A person with the Admin or Billing role in the dealer's Claude organization gives that approval.